You want a ticket-search tool to be called only from Claude's scripts through programmatic tool calling, and you also list it by name in `tool_choice`. The Claude API rejects that combination with an `invalid_request_error`. Decide which goal matters more. To keep the tool script-only, take it out of `tool_choice` and leave Claude to call it from code. To keep naming it in `tool_choice`, edit the tool's `allowed_callers` field so that it includes `"direct"`.